**Q: I ran the MCP Inspector in Docker, entered my tokens, restarted the container, and they're all gone. Bug?**

That is expected behavior in MCP Inspector v2. On a desktop the Inspector puts secrets in the operating system's keychain, but a container doesn't have one. If nothing is mounted at `/home/node/.mcp-inspector`, the Inspector holds secrets in memory for that session only, and they disappear when the container exits.

Mounting a volume at that path makes them persist, with a tradeoff: secrets then go into a `secrets.json` file on the volume, and that file is plaintext unless you give the Inspector an encryption key.